**Old breakpoints that come back in a new thread**

An agent that sets a prompt caching breakpoint on each turn accumulates many of them in its history. That history matters when the agent restarts a Claude API message thread (beta header `message-threads-2026-08-12`). If it forks the SDK helper, the first request drops the earlier turns' breakpoints automatically. If it builds a new helper from the fields and conversation of the old one, nothing is removed, and five marked blocks would exceed the limit of 4 and return a 400 `thread_unsupported_request` error. Before creating a helper from `thread.params`, check how many `cache_control` blocks the request will hold.